The enteroendocrine cell example in the risk assessment skill (Skill 2) of Anthropic's bio-research plugin describes a single-cell RNA-seq (scRNA-seq) project with two high-risk assumptions. Risk is scored from 1 (very likely) to 5 (very unlikely), and both assumptions score 5. The first, "New cell types can be validated experimentally," takes 24 months to test. The second, "Knockout will yield biologically relevant phenotype," takes 30 months. The skill labels this combination, two risk-5 assumptions at 24+ months, a red flag.